**I'm new to Claude at work. Does every message count the same against my usage, and where can I see what I've used?**

Messages don't all count equally. Claude Enterprise measures usage in tokens, so long prompts and long conversations consume more than short ones. The product you use matters too. Claude Code and Claude Cowork sessions are significantly more token-intensive than chat, and a single long coding session can use many more tokens than a typical chat session. Cowork's multi-step tasks also generate intermediate token usage that you may not see.

To check your own consumption, open Settings → Usage.